**Side effects of a logo-only MDM profile in Claude Desktop on 3P**

WSL becoming blocked after a first MDM profile arrives (covered under `disableWslSessions`), and Code's shell on macOS and Linux going offline over a Setup configuration until Setup defines `allowedEgressHosts`, are known costs of a small branding profile. Every device should be updated before rollout. In return, such a profile does not displace settings that come from other sources. These costs match those of `organizationAnnouncement`, and they apply to a profile containing `deploymentLogo` by itself or with nothing but app-behavior keys.